Tomas runs IT for an architecture studio and prefers that Claude's Microsoft access use ordinary short-lived credentials rather than ones that last more than a day. The local Microsoft 365 connector in Claude Desktop on 3P, which calls Microsoft Graph from each user's device, offers this through one field on its `managedMcpServers` entry:

```json
{
  "name": "Microsoft 365",
  "server": "microsoft365",
  "clientId": "<Application (client) ID>",
  "tenantId": "<Directory (tenant) ID>",
  "continuousAccessEvaluation": "disabled"
}
```

At `disabled`, the connector keeps standard one-hour Microsoft Graph tokens. The trade-off is slower revocation, which takes effect only once the current one-hour access token expires. The default, `enabled`, instead requests tokens that live up to about 28 hours but stop working within minutes of a revocation in Entra. The field requires Claude Desktop 1.49585.0 or later.